**Questions and answers about Android-MCP**

*Which tools does Android-MCP give an agent?*
The Claude marketplace listing for Android-MCP, an MCP (Model Context Protocol) server for Android, names nine: Click, LongClick, Swipe, Drag, Type, Press, Snapshot, Notification and Wait. The listing presents them as a "Rich Toolset for Mobile Automation" and describes them as pre-built tools for gestures, keystrokes, capture, device state and more.

*How quickly does one action follow another?*
Typical latency between actions ranges from 2 to 4 seconds, according to the listing, which files this under the feature name "Real-Time Interaction". Latency here is the delay between one action and the next. As an illustration, a run of six actions has five gaps, which at the typical rate add up to between 10 and 20 seconds.

*Does Android-MCP require one specific language model?*
The listing says it does not. Its "Bring Your Own LLM/VLM" feature is described in one line: "Works with any language model." LLM stands for large language model and VLM for vision-language model.

*What is UV, and why does it come up?*
UV is a fast Python package manager, and Android-MCP requires it. The listing supplies this command to install it:

```
curl -LsSf https://astral.sh/uv/install.sh | sh
```

*Where are fuller UV instructions?*
The listing points readers who want detailed installation instructions to the UV documentation, hosted on GitHub at github.com/astral-sh/uv.